An identity administrator at a publishing house, Grace, is helping a developer get a manuscript-tracking MCP server working as a Claude connector. In Microsoft Entra ID, the company keeps the app that requests tokens separate from the app that represents the API. The MCP server URL is already registered as an Application ID URI on the API side, and she wants to know whether anything remains on the other side.

One check does remain on the client. When the OAuth client and the API are separate app registrations, the client must have an admin-consented API permission for the scope that the API exposes. Grace looks at the client registration and confirms that the permission for that scope is there and has admin consent. This is the last step of the fix for `AADSTS9010010`, the error Entra returns when it rejects the `resource` value that Claude sends.